An implementation specialist setting up a new entity with the TRES Finance plugin for Claude Code has suggestions about wallets, contacts and reports, and wants to attach each to the correct skill. The plugin's feedback skill, `tres-request-skill-update`, keeps a known-skills table that includes these reporting, contact and setup skills:

- `tres-report-analyzer`: analyze TRES report XLSX exports
- `tres-report-advisor`: recommend the right TRES report
- `tres-export-3rd-party-contacts`: export unidentified counterparties to XLSX
- `tres-import-contacts`: import contacts from CSV/XLSX
- `tres-onboarding`: full entity onboarding, which orchestrates sub-skills
- `tres-settings-management`: org and platform settings
- `tres-wallets-upload`: wallet onboarding
- `tres-upload-tx-header-validation`: bulk transaction CSV header naming validation

Her wallet suggestion maps to `tres-wallets-upload`, and a comment on choosing a report maps to `tres-report-advisor`.